**Handler names for the JS-to-native bridge in Zoom's Virtual Agent mobile samples?**

There are two, and both sit under `window.zoomCampaignSdk.native`:

```
window.zoomCampaignSdk.native.exitHandler
window.zoomCampaignSdk.native.commonHandler
```

The Zoom plugin for Claude, a partner-built plugin in anthropics/knowledge-work-plugins, names these as the bridge contract in the samples-validation reference of its virtual-agent skill. The bridge is what connects JavaScript in the WebView with the app's native code. The skill confirmed the `exitHandler` and `commonHandler` contract against Zoom's two sample repositories, zoom/virtual-assistant-android-sample and zoom/virtual-assistant-iOS-sample. It also found that those samples register the bridge only after the `zoomCampaignSdk:ready` event.